The Model Context Protocol (MCP) does not govern what a local server can reach on your machine. A server running locally can see environment variables, read the files your account can read and open outbound network connections, and nothing in the protocol limits any of this. The limits come from how you run the server process. A server that should have reduced privileges needs a boundary you enforce, such as a container, a sandbox or a VM.